Metadata and sensitivity labels are all that a Claude Enterprise organization's AI security server learns about an uploaded file from the beta file checks in Inference hooks, unless an Owner has changed one setting. These checks cover some uploads on claude.ai. Refused uploads aren't stored, neither the file nor its file frame (the data sent to the server) is retained by the check once the verdict is in, and file names, labels and content stay out of the check's records. The setting that adds the whole file to the frame is **Send file content**.